**Q: Our repo defines an MCP server in `.mcp.json`. In my Claude Code terminal session, `/mcp` says it's pending approval. My coworker got asked about it and said no by accident. What should each of us do?**

A: In an interactive terminal session, project-scoped servers defined in `.mcp.json` can require a one-time approval, so a correctly defined server may still provide no tools.

Since `/mcp` shows yours as pending approval, restart Claude Code and approve the server when asked.

Your coworker rejected the server and needs one more step first:

```bash
claude mcp reset-project-choices
```

After running that command, they should restart Claude Code and approve the server when asked.